A travel startup has a live chat concierge where waiting annoys customers, and its founder wants to weigh speed against cost before picking a Claude model. The current lineup compares like this, with base prices per million tokens:

| Model | Input / output | Comparative latency |
| :---- | :---- | :---- |
| Claude Fable 5.2 | $8 / $40 | Moderate |
| Claude Opus 5.6 | $4 / $20 | Moderate |
| Claude Sonnet 5.6 | $2 / $10 | Fast |
| Claude Haiku 5.5 | From $0.10 / $0.50 | Fastest |

Claude Haiku 5.5 is the quickest and has the lowest starting price. Claude Sonnet 5.6 is rated Fast and costs half as much as Claude Opus 5.6 and a quarter as much as Claude Fable 5.2.

The latency labels only rank the models against each other. Real response time depends on prompt length, output length, and thinking effort, so the startup should time its own conversations.